**Q: After a quarter, how much do estimates need to move before the price target should move? I'm following the earnings-analysis skill in anthropics/financial-services.**

The rule of thumb in that skill's best-practices guide, part of Anthropic's earnings-reviewer plugin, is that if estimates change by more than 5%, the price target (PT) usually changes too. The word "usually" matters, since this is a guideline and not an automatic trigger. When the PT stays the same, the earnings update should explicitly state that it is maintained. The report should also explain its valuation methodology, confirm or change the rating with a clear rationale, and connect the quarter's results to the investment thesis, updating the thesis if needed.